# Code review: an unquoted path in a Claude Code plugin hook

**Submitted change, in the plugin's hooks file:**

```json
{
  "type": "command",
  "command": "${CLAUDE_PLUGIN_ROOT}/scripts/process.sh"
}
```

**Comment 1: the path can split.** This is a shell-form hook, meaning that the `command` string is passed to a shell. `${CLAUDE_PLUGIN_ROOT}` becomes the absolute path of the installed plugin, and without quotes a path containing a space doesn't stay one word. Put double quotes around the variable, escaped for JSON:

```json
{
  "hooks": {
    "PostToolUse": [
      {
        "hooks": [
          {
            "type": "command",
            "command": "\"${CLAUDE_PLUGIN_ROOT}\"/scripts/process.sh"
          }
        ]
      }
    ]
  }
}
```

The other fix is to convert the hook to exec form with `args`, where every path is its own argument and needs no quoting. Any monitor commands in this plugin need the double-quote treatment too.

**Comment 2: the validator catches this.** Running `claude plugin validate` reports a warning for a path variable left outside quotes in a shell-form command in a hooks file. The exception is a hook that sets `shell` to `"powershell"`, for which this warning isn't raised.

**Comment 3: check the separators on Windows.** The two fixes don't produce identical strings there. Most paths that Claude Code substitutes on Windows have forward slashes, like `C:/Users/you/...`. An exec-form hook receives native backslashes instead, and so does a hook that runs through PowerShell. PowerShell is the default shell on Windows machines that don't have Git Bash installed, so even a shell-form hook can be given backslash paths there.